**We tag product reviews overnight and also run a live support chat, both on the Claude API. Can both get the half-price rate?**

Only the overnight job. Batch processing on the Claude Platform is 50% off, and output quality isn't lowered, which is why it counts among the free cost wins. What you give up is latency: it is meant for work that can wait up to 24 hours. Review tagging fits, provided a result arriving as much as a day later is acceptable. A support chat has a customer waiting for each reply, so it doesn't fit. For the chat, turn on prompt caching and trim unneeded tokens; both apply to any workload and any model.